Revoking a certificate authority (CA) on a Claude Enterprise MCP tunnel takes effect immediately. Any install of the tunnel stack that still uses the revoked CA has its requests fail from that moment. The failures continue until one of two things happens: an Owner adds the CA again, or the CA is replaced. Adding it again is ruled out when the CA's key could be exposed, which leaves replacement.